During code review, Mei notices that a teammate's script for checking an organization invitation sends a dated header she has not seen before. She asks whether the request would be wrong without it.

The script calls Get Invite, the Claude API's beta organization endpoint at `GET /v1/organizations/invites/{invite_id}`. That endpoint accepts `anthropic-version`, a header whose value is a string, and the header is optional. The reference example does include it, with the value `2026-10-21`:

```bash
curl https://api.anthropic.com/v1/organizations/invites/$INVITE_ID \
    -H 'anthropic-version: 2026-10-21' \
    -H "Authorization: Bearer $ANTHROPIC_API_KEY"
```

So Mei's teammate is following the documented example. The header is not marked as required for Get Invite, and when it is sent, `anthropic-version: 2026-10-21` is the value the example uses.